An administrator who needs to create a plugin marketplace, connect it to a repository or delete it does that work in claude.ai. Automation takes over for looking marketplaces up and for choosing the installation setting that an organization marketplace's plugins inherit when they lack their own. For Claude Enterprise organizations, those read and default-setting operations belong to the Plugins API, under the path `/v1/organizations/plugin_marketplaces`.